An integrations developer connects an agent to a vendor whose refresh tokens run to about 6,000 characters. Before she stores one in a Managed Agents vault, she wants to know how long a refresh token may be.

Version 2.61.0 (2026-09-04) of the Anthropic Java SDK raised the Managed Agents vault refresh token limit to 8192 characters. Her 6,000-character token falls within that limit, while a token longer than 8192 characters would exceed it.

Her teammate, who defines the vault credentials in Terraform, has an interest in the same release. Version 2.61.0 listed a client change that kept vault credential secrets out of Terraform state with write-only arguments. Both changes were reported under the same version and date.